**Q: We set a retention period for Code sessions in Claude Desktop. How do I get idle SSH and WSL sessions deleted too, and is that risky?**

Use `codeSessionRetentionIncludeSshAndWsl`, a boolean managed configuration key that Claude Desktop added in v18.19841.1 (2026-12-01). It is off unless it is `true`, and it acts only where `codeSessionRetentionDays` is set, so put both keys in the same configuration. Its JSON form is:

```json
{
  "sessionRetention": {
    "codeIncludeSshAndWsl": true
  }
}
```

The risk is real. Sessions that are already past the retention period plus 7 days can be deleted soon after a device gets the key, and a delete cannot be undone. Files on the SSH host and inside WSL stay where they are.